**A colleague told me the Viewer role can list vault credentials on Claude Models on Google Cloud (Anthropic managed). Doesn't that mean Viewers can copy our secrets out of the vault?**

Your colleague is right about listing, but the secrets don't come back in the response. `roles/claude.viewer` includes the Google Cloud IAM permission `vaults.get`, which authorizes `GET /v1/vaults/{vault_id}/credentials` along with reading the vault and reading an individual credential. A Viewer can therefore see which credentials a vault holds.

The service never returns a credential's secret fields. That is how the service behaves rather than a limit of the Viewer role, so callers with `roles/claude.user` or `roles/claude.admin` don't receive those fields either.